ANJU Singapore Property Search does more than run searches for Singapore homes. The plugin teaches Claude to use the tools of ANJU (anjuspace.com) to compare homes with one another. Through the same tools, Claude is taught to check HDB price history, what is nearby and commute times from within a conversation.